**Reference for cloud administrators: billing, sign-in and controls for Claude Code**

When Claude Code is deployed through one of the four cloud options below, usage is billed pay-as-you-go, and the administrator works with that cloud's own tools for cost tracking and control. Each option is available in multiple regions of its cloud.

| | Amazon Bedrock | Claude Platform on AWS | Google Cloud's Agent Platform | Microsoft Foundry |
|---|---|---|---|---|
| Billed through | AWS | AWS Marketplace | GCP | Azure |
| Cost tool | AWS Cost Explorer | AWS Cost Explorer | GCP Billing | Azure Cost Management |
| Authentication | API key or AWS credentials | API key or AWS credentials | GCP credentials | API key or Microsoft Entra ID |
| Enterprise features | IAM policies, CloudTrail | IAM policies, CloudTrail | IAM roles, Cloud Audit Logs | RBAC policies, Azure Monitor |

Three of the four are matched to the cloud an organization already builds on. Amazon Bedrock suits AWS-native deployments, Microsoft Foundry suits Azure-native ones, and Google Cloud's Agent Platform, previously called Vertex AI, suits GCP-native ones. Claude Platform on AWS is defined by a different need: billing through AWS Marketplace combined with Claude API features.

Two details are worth checking before a rollout. The Google option is the only column whose authentication is cloud credentials alone, while the other three also accept an API key. The two AWS columns match in every row except the billing channel, so a finance team that sees Claude Code spending in AWS Cost Explorer could be looking at either option.